**`read:rbac_groups` and `write:plugins` in a pilot rollout**

`read:rbac_groups` and `write:plugins` are the two Enterprise Admin API key scopes that a pilot-group plugin rollout uses in Claude Enterprise. The first allows the group lookup with `GET /v1/organizations/rbac_groups`. The second allows changes to installation settings through the Plugins API, and it acts only on the organization where its key was created. An enterprise with several linked organizations has two choices: create one key with both scopes in the organization that holds the plugin, or use a second key created there for the write steps.